`client.apiKey` is the property where `AnthropicBedrock`, the Bedrock client for Claude, keeps its key in the v1 TypeScript SDKs. In v0 the same value lived in `client.authToken`.

```typescript
// v0
const oldKey = client.authToken;

// v1
const key = client.apiKey;
```

A related v1 change covers the AWS client as well as the Bedrock clients: passing `apiKey: null` clears the key, and the client then signs its requests with AWS credentials.